**Q: I'm building a mobile app in React Native and want my own video UI on top of Zoom. Is there a Claude skill for that?**

Yes. The partner-built Zoom plugin in the anthropics/knowledge-work-plugins GitHub repository includes a skill named `zoom-video-sdk-react-native`, stored at `partner-built/zoom-plugin/skills/video-sdk/react-native/SKILL.md`. It is meant for React Native apps that need fully custom mobile video session experiences built on Zoom Video SDK.

The skill's description names four things it works with: the `@zoom/react-native-videosdk` package, event listeners, helper-based APIs and backend JWT token flows. It also links to a setup guide covering the package and platform setup baseline, along with a page of common mobile product patterns.